An accessibility bot patches missing labels and broken markup in web storefronts, and it runs on Claude Fable 5.1 because the team wanted the best results. When the developer tries the model one tier below on the same tickets, it fixes about as many.

This is saturation: both models already solve nearly everything in the workload, so the stronger one has little room to show an advantage, and the cheaper one wins. Anthropic measured such a case on one coding subset that Claude Fable 5.1 and the model one tier below it both largely saturate. The lower model at its default effort matched Claude Fable 5.1 for a fraction of the cost.

That result belongs to one subset and is not a guarantee. The team should compare cost per completed task on its own tickets, including the hardest tenth, before moving down a tier.